**Filtering Drive files by folder, person, property or state**

To match on a parent folder or on a person, a Google Drive API v3 search puts the value first, then `in`, then one of `parents`, `owners`, `writers` or `readers`. Key-and-value matches on `properties` or `appProperties` need `has`. Only `=` and `!=` are available for `trashed`, `starred`, `sharedWithMe`, `visibility` and `shortcutDetails.targetId`.

```
'user@example.com' in owners
appProperties has { key='x' and value='y' }
visibility = 'anyoneWithLink'
```

The google-drive-api skill in claude-tag-plugins documents these terms for the `q` parameter of `files.list`.